A systems administrator at a regional newspaper keeps a spreadsheet of automated visitors. Under Anthropic he has three rows: ClaudeBot, Claude-User and Claude-SearchBot. A new name, `Claude-Agent`, turns up in the access logs, and he is about to file it as a fourth crawler.

It belongs in a different category. ClaudeBot, Claude-User and Claude-SearchBot are among Anthropic's robots, meaning its crawlers and fetchers. `Claude-Agent` marks agentic browser use, which happens when a Claude product such as Claude Duet uses a browser hosted by Anthropic to complete a task at a user's direction. Those requests come from a real browser on Anthropic's infrastructure.

His spreadsheet should therefore hold two groups: robots and agentic browser traffic. The preferences he sets for the robots are independent of whether he allows `Claude-Agent`, and he can manage each group separately.